Claude Models on Google Cloud (Anthropic managed) is a separate product from Google Vertex AI. Anthropic operates the former, while Google operates Vertex AI. Claude on Vertex AI is now called "Claude Models on Google Cloud (Google managed)" and belongs to Google Cloud's Agent Platform. The Google-managed offering has its own endpoints, request format and feature set, and its SDK client is `AnthropicVertex`.